Kenji has Claude Code open in one terminal for his API and in another for the front end, with a few helpers working in the background. He wants Claude to send a note to one of them and keeps guessing what to call it.

The `/list-agents` command in Claude Code, also available as `/peers`, ends the guessing. It lists the subagents, agent team teammates and other Claude Code sessions that Claude can message, with the name to use for each:

```
/list-agents
```

Kenji reads off the name and uses it when he asks Claude to send the message.

The command is available only in sessions where cross-session messaging is enabled. Teammate rows, and the first line showing this session's own name, require Claude Code v2.1.239 or later.